# Worked example: one idle event through the Slack bridge

Suppose a developer is running the `claude-quickstarts` Slack × Claude Managed Agents bridge and has changed a tool's permission policy from `always_allow` to `always_ask`, without adding any way to approve tool calls.

**The endpoint.** Earlier, in Claude Console under Manage → Webhooks, she registered `<url>/managed-agents/webhook` (with her tunnel URL as `<url>`) for `session.status_idled` and `session.status_terminated`. She copied the `whsec_…` key to `ANTHROPIC_WEBHOOK_SIGNING_KEY` and used the same workspace as her Anthropic credentials, which the setup requires.

**The event.** A user mentions the bot and the agent tries to use the `always_ask` tool. The session idles with `stop_reason: requires_action`, and Anthropic sends `session.status_idled`.

**Unwrapping.** The SDK's `unwrap()` takes headers as `Record<string, string>` and not as a fetch `Headers` object, so they are converted first:

```ts
const headers = Object.fromEntries(req.headers);
client.beta.webhooks.unwrap(body, {headers});
```

**Choosing what to post.** The bridge reads the idle event's `stop_reason`:

| `stop_reason` | Posted in Slack |
|---|---|
| `end_turn` | The agent's reply |
| `requires_action` | A warning that the agent is waiting on an approval nobody can give |
| `budget_reached`, `refusal`, `retries_exhausted` | A warning |

Here the thread receives the approval warning, not the agent's half-finished preamble.

**The fix.** This outcome is why `agents/slack-assistant.md` ships with `permission_policy: {type: always_allow}` on the toolset: the bridge has no approval surface. She can restore that policy, or add an approval flow such as a Slack button that sends `user.tool_confirmation`. With such a flow in place, the bridge's setup guide says to switch risky tools back to `always_ask`.